Two code samples sit open on a developer's screen, both claiming to reach Claude through Amazon Bedrock, and they look nothing alike. He is building a tool that drafts product descriptions for a ceramics shop and cannot tell which sample to follow.

The samples differ because Amazon Bedrock has two endpoints for Claude:

| Endpoint | APIs served | Name |
| --- | --- | --- |
| `bedrock-mantle` | Messages API at `/anthropic/v1/messages` | Claude in Amazon Bedrock |
| `bedrock-runtime` | `InvokeModel` and `Converse` | Claude on Amazon Bedrock |

A sample that calls `InvokeModel` or `Converse` belongs to `bedrock-runtime`. A sample that posts to `/anthropic/v1/messages` belongs to `bedrock-mantle`. If he wants his requests to have the same shape as requests to the Claude API, `bedrock-mantle` is the endpoint to pick. The product names differ by a single word, "in" versus "on," so the endpoint name is the more reliable clue.